`PLAN.md` is where Anthropic's single-agent-loop-kit skill records the outcome of the baseline run: tasks complete, latency, tokens and model calls per task, the noise band (how far the score moved between reps), and the tokens the run used next to the estimate given beforehand. From then on, every run is estimated from the baseline:

```bash
estimate.py <flow dir> baseline --reps <r>
```

That estimate covers every task and is far closer than the one made from the probe, the earlier two-task trial.